Members still see the old build, even though the pipeline's upload to the Claude Enterprise Plugins API succeeded. One explanation is that the plugin stores incoming versions without serving them, waiting for someone to choose one as the served version. That is the expected behavior when the plugin is pinned. The uploaded version exists in the history and can be promoted by passing its ID as `served_version_id` in a request to `POST /v1/organizations/plugins/{plugin_id}`.